# Exam question with model answer: one backend, two retention groups

**Question.** A single backend sends Claude requests for all of a company's end customers. Some are eligible for zero data retention (ZDR) and some are not, and each group has its own workspace. Explain how the backend routes requests, how the setup is tested, and what limits apply to the 30-day retention workspace.

**Model answer.**

*Routing.* One workload may serve both groups if it picks the workspace per request from the company's eligibility results. The mechanism depends on the platform. On the Claude API the workload holds a credential for each workspace, such as a service account's federated token. On Claude Platform on AWS and Claude Models on Google Cloud (Anthropic managed), the request itself names the workspace. Because some resources are scoped to a workspace, a workload that switches can't reach those in the old one, so the company checks which resources are affected.

*Testing.* Two separate requests answer two separate questions. To confirm routing on the Claude API, send one request through each workspace and check that the `anthropic-workspace-id` response header equals that workspace's ID; until access is on, this test uses a model that doesn't require data retention. To confirm access, send one request through the eligible customers' workspace to a model that the company's terms cover.

*Limits.* Where a company's Business Associate Agreement (BAA) covers protected health information (PHI) only with ZDR, PHI must stay out of any workspace with 30-day retention, including the one for ineligible customers. Using PHI with a model that requires 30-day retention calls for asking the Anthropic account team about a separate HIPAA-ready organization and withholding PHI until they confirm that it's ready.

**Grading note.** Answers that merge the two tests into one lose credit.